Marco manages a bicycle repair shop. Last year he began a repair-tracking app in Bubble, the visual app builder, and left it half finished. Now he would rather describe the missing parts in words and see the results as they arrive.

The Bubble MCP, a connection between Claude and Bubble that is in beta, supports this way of working. Claude can either create a new app in the user's Bubble account or connect to one the user already has, so Marco does not need to start over. He asks Claude to connect to his existing app and describes the screens and logic he wants, such as an intake form and a list of open repairs. Claude builds them and shares preview links, which let Marco watch the app take shape.